**Reporting, contact and setup skills known to `tres-request-skill-update`**

The known-skills table in `tres-request-skill-update`, the TRES Finance plugin's feedback skill for Claude Code, includes these entries:

- `tres-report-analyzer`: analyze TRES report XLSX exports
- `tres-report-advisor`: recommend the right TRES report
- `tres-export-3rd-party-contacts`: export unidentified counterparties to XLSX
- `tres-import-contacts`: import contacts from CSV/XLSX
- `tres-onboarding`: full entity onboarding that orchestrates sub-skills
- `tres-settings-management`: org and platform settings
- `tres-wallets-upload`: wallet onboarding
- `tres-upload-tx-header-validation`: bulk transaction CSV header naming validation